`!fast` is the Claude Tag command for fast mode in Slack, added in the Claude Code 2.1.290 changelog. Mentioning Claude with it switches a thread to fast mode and moves the thread to Opus if needed. While the mode is on, replies show (fast). Adding `off` switches the thread back.

```
!fast
!fast off
```